A claims operations lead has a signed list of what her agent must get right. Some items are simple, like the correct policy number; others, like whether an explanation is sound, need judgment. She wants to score both consistently.

Anthropic's forward deployed engineers recommend turning an agent's acceptance criteria, the standards approvers agreed to judge it on, into graders. Their December 2026 playbook describes two kinds. Where an answer can be matched, a code-based check does the grading. For judgment calls, a model scores the output against a rubric drafted by subject matter experts (SMEs), and SMEs review a sample. The engineers typically weight graders by what an error costs, noting that in most regulated workflows a missed error matters far more than a false alarm. Their reference for this work is "Demystifying evals for AI agents."